Netomi's stream-based agentic runtime is the technology in its Agentic Digital Experience (ADX) product that keeps interpreting what a customer is doing on a brand's site. According to Netomi CEO Puneet Mehta, the runtime draws on work prepared in advance as customers browse, and it saves live reasoning for what is actually changing. The prepared work comes from primed reasoning, in which models go through much of a brand's complexity ahead of time.